A platform engineer at a logistics company manages her organization's Slack setup for Claude as code. She wants to know where two values originate: the environment Claude's sessions run in, and the rule for what Claude does while a Slack guest is in a channel.

The Anthropic Terraform provider, which is in public beta, reports this in the `anthropic_beta_claude_tag_slack_workspace` resource. The block `sources.environment_id` gives the settings level that `environment_id` comes from, and `sources.guest_policy` gives the level that `guest_policy` comes from. Each of the two blocks has the same six nested attributes:

- `default`
- `slack_channel`
- `slack_default`
- `slack_grid_channel`
- `slack_parent_channel`
- `slack_workspace`

Both blocks and all six attributes in each are read-only, so she inspects them and does not set them. The values themselves are configured under `settings`.